**Remote-only servers in the MCP Registry**

A remote-only server is a Model Context Protocol (MCP) server that is available only at a public remote endpoint. Its metadata can be published to the MCP Registry, currently in preview, without any package. The publisher skips the Node.js and npm prerequisites, skips adding the `mcpName` verification property to `package.json`, and skips publishing to npm. One condition remains: the remote URL must be publicly accessible.